**Q: An agent on our self-hosted Claude Managed Agents server just ran a Claude model on Bedrock that didn't exist when we installed the server. How did it know about that model?**

The server learned about it from Amazon Bedrock. With the `bedrock` provider, `inference.list_models` (`CMA_INFERENCE__LIST_MODELS`) controls whether the server reads Bedrock's lists of Claude models, and it is `true` unless you change it. Those lists let agents use a model that came out after your server's release, so what you saw is the default at work.

Setting `inference.list_models` to `false` stops the server from reading the lists. The setting exists only for `bedrock`. It doesn't apply when `inference.provider` is `anthropic`, `vertex`, `foundry`, or `gateway`.